**Missing MCP connector in a shared Claude Code environment**

A member enables an MCP connector on a Claude Code cloud session or scheduled task, yet the session starts without it. In an organization-shared environment on a Team or Enterprise plan, this can happen to unlisted connector hosts under two conditions: network access is **None**, or at any point the environment was saved at **Limited** with the **Allow package managers** checkbox cleared. The fix, which reaches sessions that start afterward, needs an Owner, who chooses **Limited** and enters the host from the connector's server URL in **Allowed domains**.